# The thread model of a Managed Agents multiagent session

In Claude Managed Agents (beta), a coordinator agent can delegate to other agents within one session. Every agent runs in a thread, a context-isolated event stream with its own conversation history.

The session-level event stream is itself a thread, called the **primary thread**. It carries the coordinator's trace and a condensed view of what subagents do: their thread status transitions and the messages sent between threads. It does not show every subagent tool call. That detail is available from the per-thread endpoints.

The API represents a thread as a `SessionThread` object:

| Field | Content |
|---|---|
| `id` | The thread's identifier |
| `status` | `running`, `idle`, `rescheduling` or `terminated` |
| `agent` | The agent that the thread runs |
| `parent_thread_id` | Null for the primary thread |
| `workflow_run_id` | Null except on the threads of a workflow run |
| `archived_at` | The thread's archive field |
| `stats`, `usage` | Optional |

A session's thread list includes the primary thread, and its null `parent_thread_id` identifies it. A workflow run is work that an agent starts through dynamic workflows.

The `agent` field takes one of three forms. Normally it is a resolved snapshot of the agent config, with `id`, `name`, `model`, `system`, `tools`, `skills`, `mcp_servers` and `version`. The thread of an advisor, which an agent consults mid-turn, has only `{"type": "advisor", "model": ...}`. An agent that a workflow or the coordinator defines has the `inline` form, which is the session agent's config minus `id`, `version` and `multiagent`, with its own `name`, `description` and `system`.

Thread statuses roll up into the session's status. One `running` thread is enough to make `session.status` read `running`, so that value does not by itself show that the coordinator is the thread at work.